A genealogy site lets members talk through family records with an assistant built on Claude Haiku 5.5. A contractor hired to build a mobile version asks for the saved chats, planning to continue them from the contractor's own, entirely separate account. Those chats include `thinking` blocks, the content blocks that hold the model's reasoning.

That plan runs into an account rule. A thinking block from Claude Haiku 5.5 is usable in exactly two places: the account that produced it, and any account linked to that one. The contractor's account is neither, so the saved blocks won't work there.

The site's developers should have the stored chats replayed through the account that originally produced them. If the contractor's account were linked to the site's account, the blocks would work in it too.